**Q: I'm new to all this. The nf-core test run finished and printed a lot of text. How does the nextflow-development skill tell whether it actually worked?**

It uses two checks. After a test-profile run (the small-data trial that must pass before real data) written to `test_output`, the `nextflow-development` skill in Anthropic's Bio-Research plugin verifies the result with these commands:

```bash
ls test_output/multiqc/multiqc_report.html
grep "Pipeline completed successfully" .nextflow.log
```

The first confirms that the MultiQC report file exists in the output directory. The second searches the Nextflow log, `.nextflow.log`, for the text "Pipeline completed successfully". Should the test fail, the skill sends you to its `references/troubleshooting.md` file.